When Claude declines to classify a support ticket, the response lacks complete text, so there is no full summary and intent to extract. Anthropic's deployed ticket routing function, written with the Python SDK, therefore stops with an error ahead of the parsing step. It detects the case from the `stop_reason` field of `message`, the response returned by `client.messages.create`:

```python
if message.stop_reason == "refusal":
    raise RuntimeError("Claude declined to classify this ticket.")
```